Twenty-seven tools, by the count in a Claude marketplace listing, span a full authoring and publishing workflow in six areas. One is moving items and pages through approval, and another is uploading, browsing and removing media. A third is composing pages from zones and modules. The fourth handles content items across multiple locales: retrieving, creating, updating, publishing or deleting them. The fifth inspects or changes content models, component models and page templates, and the sixth discovers instances, locales, containers and sitemaps. These 27 tools belong to the Agility CMS MCP server.